**Q: Under SEP-2322, can my MCP server still send an elicitation or sampling request during the same client requests as before?**

Not necessarily, because the scope was narrowed. SEP-2322 (Multi Round-Trip Requests), a Model Context Protocol proposal created on 2026-02-03, specifies the subset of client requests on which a server can send a server-initiated request. Compared with the spec at the time, that is a reduced scope, and the proposal labels it a breaking change. It is a second breaking change, separate from the replacement of the mechanism for sending server-initiated requests. Before relying on a server-initiated request during a particular client request, confirm in the current MCP specification that the combination is allowed.